A graduate student studying how AI agents write business documents is reading a sample hiring analysis and wants to know where its numbers were supposed to come from. Did the report state its inputs, or do the figures appear without attribution?

The answer sits in the footer. The sample report `hiring_decision.md`, part of the chief of staff agent example for the Claude Agent SDK in the anthropics/claude-cookbooks repository, names three files as its data sources:

```
**Data Sources:** hiring_costs.csv, burn_rate.csv, revenue_forecast.json
```

Two are CSV files, `hiring_costs.csv` and `burn_rate.csv`, and the third is a JSON file, `revenue_forecast.json`. The same footer credits the analysis to the "Chief of Staff Financial Analysis Team" and sets the next review for after the July 2024 revenue close. Because TechStart Inc, the company in the report, is made up, the student should record these figures as sample data.